Google Cloud IAM is where you give your team access to Safety Cases in a Cloud Storage bucket used for Enterprise Frontier Safeguards (EFS) customer-owned storage, a Claude Platform beta. The EFS setup file leaves this access out. Reviewing requires list and read access under five folders in your organization's folder: `transcripts/`, `review-cases/`, `review-summaries/`, `review-notices/`, and `review-responses/`. Responding additionally requires creating files under `review-responses/`. Keep read access to those five folders only, and keep create access to `review-responses/` only.